Claude Opus 5 accepts two kinds of input, text and images, and returns one kind of output, text. Its context window is 1M tokens. On the current tokenizer, which arrived with Claude Opus 4.7, 1M tokens corresponds to roughly 555k words or 2.5M Unicode characters. Both conversions are approximations. Claude Opus 5 is a legacy model that remains available, with the ID `claude-opus-5` on the Claude API.